A sample Security posture detection rule from Anthropic has two parts: a plain description of what to alert on, and a query that is not tied to any particular query language. The query's vocabulary comes from three places. Field names such as `actor.type` belong to the Compliance API Activity Feed. `stored_at` stands for the time you stored the activity in your security information and event management (SIEM) system. Every remaining name, `allowed_user_ids` for example, is a list or alias of your own.